A sales director at a furniture wholesaler has a junior rep, a regional manager and a systems administrator who all want to use an AI assistant with the company's prospect records. He wonders whether each of them would see the same things. The company uses the Supersei sales CRM, and the answer is in the marketplace listing for the Supersei CRM connector. According to the listing, Claude signs in to Supersei with the user's Supersei email and inherits that user's role. An agent sees their own leads, the prospective customers in the CRM. A manager sees their team, and an admin sees the organisation. If the three staff hold the agent, manager and admin roles, Claude's view differs for each of them along those lines.